**`pypi.org` and `files.pythonhosted.org` in `allowedEgressHosts`**

`pypi.org` and `files.pythonhosted.org` are the hosts an admin adds to `allowedEgressHosts` so pip can install packages in the advanced file analysis sandbox, the VM where Claude runs code during Chat in Claude Desktop on third-party (3P), version 2.42304.0 or later. Package managers contact their default index, so other managers need their own index hosts listed. One entry can also open the sites of common package managers. By default, sandbox commands run without an approval prompt, and they can upload anything the sandbox reads to a listed host and run what they download from it.